**Is there a log message telling me the proxy picked up my new cert? We run a Claude Enterprise MCP tunnel on Docker Compose with a server certificate we supply, and I'm switching its CA.**

There is. In the install's deployment directory, run:

```bash
docker compose logs --since 1h mcp-proxy
```

Look for `TLS certificate reloaded`, and then read its timestamp. The line shows that the host has stopped serving the old server certificate only when its time is later than the moment you copied the new files. If you copied them at 14:20, a reload logged at 14:05 proves nothing, while one at 14:21 counts. The line speaks only for the host whose logs you're reading, so check each host separately.